Beatriz, a bookkeeper, passed Claude's age check last week by uploading a photo of her passport. Her brother insists that Anthropic now has a copy of the passport on file. She thinks Anthropic has nothing at all. They want to know who is right.

Neither is quite correct. Anthropic doesn't store a user's ID or image from Claude's age verification, so it holds no copy of her passport photo. It does keep something: the result of the check and details about it, which can include the method used. In Beatriz's case that could be the fact that she used ID verification. The document image itself went to the third-party provider, Yoti or Persona, which deletes it after the age is checked.